A portfolio analyst at an advisory firm wants one percentage for how much of a household sits in private funds. The fund values are from last quarter, while the brokerage balance is from yesterday.

Anthropic's `alts-brief` skill, part of the Claude for Financial Advisors plugin, prefers allocation or exposure percentages that the connected platform reports itself, cited to that platform. Adding an alternatives NAV (net asset value) to a liquid balance by hand is discouraged because the two may be valued as of different dates, and a platform-computed percentage is the defensible number.

When figures must be combined, whether an alts NAV onto a liquid balance or one fund's NAV onto another's for an alts total, the brief names the values and as-of dates and presents the result as approximate. Where dates differ, it is called an estimate valued as of different dates, never a value at one date.